`client.beta.sessions.create` is the Python SDK call where a GitHub repository gets attached to a Claude Managed Agents (beta) session. Besides the agent ID and `environment_id`, it takes a `resources` list. An item of type `github_repository` supplies the repository's HTTPS `url`, and it can also give a `mount_path` for the clone and an `authorization_token` for GitHub.

```python
session = client.beta.sessions.create(
    agent=agent.id,
    environment_id=environment.id,
    resources=[
        {
            "type": "github_repository",
            "url": "https://github.com/org/repo",
            "mount_path": "/workspace/repo",
            "authorization_token": "ghp_your_github_token",
        },
    ],
)
```